**If a budget Claude model gets a task wrong, all I lose is a few cheap tokens, no?**

You lose more than that, because a failure on the Claude API is paid for three times. The failed attempt still bills its tokens. The retry is billed after it. Then comes whatever the failure costs downstream, such as a person fixing a bad result or a later step working from wrong output. A low token price reduces only part of that total. This is why cost and quality are judged together whenever you reduce Claude API spend: a model's price says little until you know how often it completes the task, and the useful measure is cost per completed task.